**I put `amount: "20"` in my Claude Managed Agents session budget expecting twenty dollars, and the agent paused almost right away. What happened?**

You capped the session at twenty cents. The `amount` in a session budget is expressed in cents, so `"500"` means $5 and twenty dollars is `"2000"`.

The `budget` object is a hard dollar cap on the session's spend, with this shape:

```
{type: "limit", max_list_cost: {amount, currency}}
```

When the cap is reached, the session pauses in the `idle` status, and the attached `stop_reason` gives more information about why the agent stopped working. Since this session was created with a budget, you can change that budget or remove it. Fix the number in your creation code rather than dropping the field, because a session created without `budget` cannot get one later.